An endpoint engineer's inventory shows Claude Code installs of many ages across the company, and a few older ones still start through a gateway despite the provider restriction she deployed for the HIPAA rollout.

Versions older than v2.1.285 ignore `allowedProviders`, which is why those computers can still start on a cloud provider or a gateway. The managed setting `requiredMinimumVersion` closes most of the gap when added to the same managed settings:

```json
{
  "allowedProviders": ["anthropic"],
  "requiredMinimumVersion": "2.1.285"
}
```

With this in place, v2.1.163 through v2.1.284 refuse to start. Anything before v2.1.163 ignores `requiredMinimumVersion` as well as `allowedProviders`, so neither key stops it and those computers have to be updated. Running `claude --version` in a terminal shows which group a machine belongs to; a supported installation prints `2.1.285 (Claude Code)` or higher.